The `x-api-key` header is one of two places where Anthropic's Admin API looks for an API key; `authorization: Bearer` is the other, and both are valid.

```http
x-api-key: sk-ant-admin...
```

```http
authorization: Bearer sk-ant-admin...
```

SDK and `ant` CLI releases that send API version `2026-10-21` choose the bearer form. With the default SDK client or the CLI, the header needn't be written by hand, because the key is read automatically from `ANTHROPIC_API_KEY`.